To look over time entries, projects, tasks or invoices while working in Claude, a Harvest user can ask for them in conversation, for example with "what did I work on this week". The condition is existing access: the records must be ones that the person's Harvest account can already reach. This review ability comes from the Harvest plugin in the Claude marketplace.